**`r.isAnswered` on a `$.model.complete` result**

`r.isAnswered` tells a Claude Code mod whether the model answered its `$.model.complete` call, where `r` is the awaited result. Check it first, because `r.text` exists only when there was an answer, and a Claude API failure doesn't reject the call. When `r.isAnswered` is `false`, read `r.reason` to learn why. Rejection is reserved for a request Claude Code won't send, such as one naming a model your organization blocks.

```javascript
const r = await $.model.complete({ model: 'haiku', prompt: e.args })
const label = r.isAnswered ? r.text.trim() : 'unknown'
```